**`server_tool_use` counts in `session.usage`**

`server_tool_use` is the part of a Claude Managed Agents (beta) `session.usage` event that holds request counts for server tools. Its `web_search_requests` count is priced per request into list cost, the session's running total at public list rates, at $10 USD per 1,000 searches. Its `web_fetch_requests` count reads `0`, because web fetch requests carry no per-request charge and are not metered. A zero in that field is therefore not evidence that the session made no fetches.